# Worked example: reporting browser state in the Claude Messages API

An application controls a browser and answers calls to browser toolset members through the Claude Messages API (`POST /v1/messages`). A toolset member's `tool_use` block can carry `toolset_name`, which gives the toolset family the member belongs to. That value is 1 to 64 characters matching `^[a-zA-Z0-9_-]+$`, and it sits beside the block's `id`, `name` and `input`.

Suppose one tab was open, and a successful call opened a second tab that is now active. The application reports this with a `browser_state` block inside the `tool_result`:

```json
{
  "type": "tool_result",
  "tool_use_id": "call_07",
  "content": [
    {
      "type": "browser_state",
      "tabs": [
        {"tab_id": "tab-1", "title": "Catalog", "url": "https://example.com/catalog"},
        {"tab_id": "tab-2", "title": "", "url": "https://example.com/item/9", "active": true}
      ],
      "state_changes": [{"type": "tab_opened", "tab_id": "tab-2"}]
    }
  ]
}
```

Both tabs appear because `tabs` is the full inventory after the call rather than a delta. The array holds at most 100 entries and may be empty. Since it is non-empty here, exactly one entry has `active: true`.

The application chose the `tab_id` values itself. Each is 1 to 4096 characters and unique within the inventory. The empty `title` on the second tab is valid, because `title` and `url` may each be empty, up to a maximum of 4096 characters.

Side effects, meaning opened tabs and download state changes, go in the optional `state_changes` field. The model never sees any of these raw fields, because the server renders the model-visible text from the block. A `tool_result` may hold at most one `browser_state` block, and only when it is a non-error result answering a browser toolset member `tool_use`.